A job that already lists the members of a Claude Enterprise organization needs no extra scope to look up custom roles or their permissions through the Admin API. Those role reads work with an organization-level Enterprise Admin API key and return the organization's own catalog. Groups use a separate scope, `read:rbac_groups`, while the custom-role endpoints take the same one as member and invite `GET` requests: `read:members`.